**Background work in Claude Code 2.1.329**

Claude Code, Anthropic's agentic coding tool for the terminal, can keep several kinds of work going beside the main conversation. Release 2.1.329 changed how that work is listed, counted and ended.

The `/tasks` screen gained four kinds of entry: the scheduled tasks belonging to the current session, the wakeups set by `/loop`, the goal, and the forks of the current conversation. Pressing x on one of them stops it, but only after Claude Code asks. Counting was unified in the same release. The header of `/tasks` and the background count in the footer became one number, and that number covers shells, monitors, MCP calls, agents, workflows and scheduled tasks.

Scheduled tasks also changed in how they survive between sessions. Most tasks that earlier versions had saved need to be scheduled again in new signed-in sessions. Such a task still runs when its own session is reopened with `--resume`. The 'Exit and stop tasks' choice was changed to end the session's scheduled tasks, so they do not run again on resume. One exception applies: the tasks are not ended this way when the user exits while Claude is responding.

Hooks received a matching correction in labelling. Stop and SubagentStop hooks are given a list named `background_tasks`, and from 2.1.329 a Monitor's script appears there as `monitor`. Before the change it was listed as `shell`.